The Legacy ZDR exception on Claude Platform covers an existing workspace on Legacy Zero Data Retention (ZDR) that gets its first customer-owned bucket through Enterprise Frontier Safeguards (EFS, in beta). A storage change takes time to apply, and during that time a workspace's Sealed Safety Data might otherwise go to Anthropic-managed storage. For this kind of workspace, Anthropic retains no more of its data than on Legacy ZDR until the change takes effect.